**Q: I heard Ramp deliberately builds for the next AI model instead of the one it has today. Is that accurate?**

Yes, with a qualification. Ramp CTO Rahul Sengottuvelu told Boris Cherny, creator of Claude Code, in an Office Hours interview that Ramp came to realize it should build for whatever model is coming next, or the one after that. As the team built harnesses (the systems around the model), it learned "to step back and just wait it out." The reason was repetition: Ramp kept removing scaffolding over and over because the model had outgrown the harness. Sengottuvelu added that Ramp is not perfect at this, and that it also has to make the product work today, "because otherwise we won't have a business."